# Worked example: asking questions of a PostgreSQL database from Claude Code

An analyst keeps copying query results from a PostgreSQL database into Claude Code. A direct connection through the Model Context Protocol (MCP), the open standard that gives Claude Code access to external tools and data, removes that copying. The server for the job is DBHub, published as the `@bytebase/dbhub` package. DBHub links Claude to a relational database using whatever connection string is passed in its `--dsn` option.

**Choosing the database user.** The connection string names the account that Claude's queries run under. The analyst picks a read-only user, so that nothing Claude runs can modify data.

**Registering the server.** In the shell, the analyst adds DBHub with the stdio transport and gives it the name `db`:

```bash
claude mcp add --transport stdio db -- npx -y @bytebase/dbhub \
  --dsn "postgresql://readonly:pass@prod.db.com:5432/analytics"
```

Here `readonly` is the database user, `prod.db.com:5432` is the host and port, and `analytics` is the database.

**Checking that it starts.** At the Claude Code prompt, the analyst runs `/mcp` and looks for the `db` row. A checkmark on that row confirms that the server starts.

**Asking questions.** From this point the analyst writes ordinary sentences:

```text
What's our total revenue this month?
```

```text
Show me the schema for the orders table
```

```text
Find customers who haven't made a purchase in 90 days
```

Claude answers each request by working with the `analytics` database through DBHub, under the read-only account named in `--dsn`.